# Questions and answers: limiting the local GitHub connector in Claude Desktop on third-party inference

The local GitHub connector is the copy of github-mcp-server bundled in Claude Desktop, configured by a `managedMcpServers` entry with `server` set to `github`.

**How do I stop Claude from writing to GitHub?**
Set `readOnly` to `true`. The server starts with read tools only and does not register write tools at all.

**Can I expose only some groups of tools?**
Yes. Put a comma-separated list of github-mcp-server toolsets in `toolsets`, for example `context,repos,issues,pull_requests`. An entry without the field gets the bundled server's default toolsets.

**What controls a single tool?**
`toolPolicy` holds per-tool approval locks and works as it does for any managed server.

**Which OAuth scopes are requested at sign-in?**
The default is `repo read:org read:user`. To change it, set `scope` to a space-separated list such as `repo read:org`. The field needs `clientId` in the same entry, and it is ignored when that client ID belongs to a GitHub App.

**Which settings can I make in the in-app configuration window?**
The GitHub form has fields for the client ID, the GitHub Enterprise Server URL, toolsets and read-only mode. A non-default `scope` goes in through exported JSON or a device-management tool.

**Where is that form, and how do I check the result?**
Open **Connectors**, select **Add server**, and pick **GitHub** from **Built-in servers**. Enter a client ID if you registered an app. **Test this connection** verifies that the bundled server starts and lists its tools, and **Save Changes** stores the entry.